**Why a prepended plugin's hooks fire twice**

Hooks of an organization's prepended Claude Code plugin run two times on a tool call whenever that plugin loosens the `tool.check` verdict. The loosening triggers a second evaluation that omits only user-tier plugins, and the organization's plugin is present in that evaluation too. For the same reason its allow over a deny rule is kept, as is one from an appended organization plugin or a built-in. This double evaluation is how the sec-default mod holds deny rules against plugins a person installs.